**Q: As a reviewer, I want to know what completeness bar the clinical-trial-protocol skill sets for the sections written in Step 4. How many subsections and references should be there?**

The quality checks in Step 4 of Anthropic's clinical-trial-protocol skill (anthropics/life-sciences repository) set a requirement for each of the four sections. Section 8 must contain all 9 AE/SAE subsections, numbered 8.3.1-8.3.9, where AE means adverse event and SAE means serious adverse event. Section 9 must contain all 10 statistical subsections, 9.4.1-9.4.10. Section 10 must include all operational subsections. Section 11 must include 30-60 references organized by category. The skill lists these as items to verify before finalizing Step 4.